The `latency-optimize` workflow of the Claude API skill, which shortens the time per completed task, does not have to handle every job itself. It can hand over to four related workflows in that skill: `build-eval`, `prompt-audit`, `hillclimb` and `preserved-thinking-migration`. A user's yes to one of these handovers only starts that workflow. Its own sign-offs and its billed runs still need a yes of their own.